A game studio wants Claude Opus 5.5 to work through player bug reports in one long conversation, but finance balks at resending the growing history on every request.

Prompt caching on the Claude API addresses that cost by storing the repeated prefix, so later requests read it at the cache-read price. On Claude Opus 5.5 the list prices are $4 USD per million input tokens and $0.20 USD per million cache-read tokens.

Anthropic re-priced recorded token counts from three triage sessions on Claude Opus 5.5 at its default effort, `medium`, with the 5-minute cache and no pauses. They averaged $1.02 USD each with caching, against $6.93 USD with every input token at the input price. The saving was 85%, a factor of 6.8. The studio can run the same calculation on the `usage` fields of its own sessions, keeping output tokens unchanged.